Getting the same output from Claude for every member of an investment team is the goal of encoding screening criteria and memo formats a single time. How a team at a private-markets firm can do this encoding is one of the listed lessons in an Anthropic session that is available on demand, the webinar titled "Claude for Investing Teams."